A vice president of engineering opens a screening memo between meetings and wants to read the results at a glance. Memos from `/ip-legal:invention-intake`, a skill in Anthropic's claude-for-legal repository, use three marks. The skill has Claude walk the screens in order, beginning with novelty signals and then obviousness flags, and give each screen one of these verdicts:

```
✓ clear
🟡 flagged — needs further look
🔴 red flag
```

Each verdict comes with brief reasoning, and the skill tells Claude not to pad it. These per-screen marks are separate from the memo's bottom-line verdict of PURSUE, INVESTIGATE or DECLINE. A row of check marks does not mean that the invention is patentable, because the skill is a first-pass screen by a non-specialist and never reaches that conclusion.